The Cowork panel on a site reliability engineer's monitoring dashboard went flat overnight. Her team tracks configuration changes in a hand-edited wiki page, and nobody had written anything there.

The Claude Compliance API keeps its own record. The activity `org_cowork_otlp_settings_updated` (object `OrgCoworkOtlpSettingsUpdated`) shows that the organization's Cowork OpenTelemetry monitoring export settings were updated.

```
GET /v1/compliance/activities?activity_types[]=org_cowork_otlp_settings_updated
```

Four settings come as optional before-and-after pairs:

- `previous_otlp_endpoint` and `new_otlp_endpoint`
- `previous_otlp_protocol` and `new_otlp_protocol`
- `previous_otlp_resource_attributes` and `new_otlp_resource_attributes`
- `previous_otlp_content_capture` and `new_otlp_content_capture`

Export headers have no such pair. A single optional field, `otlp_headers_change`, tells whether they were set or cleared, and header values are never included. Comparing the pairs helps her see whether the export destination or protocol was touched before the dashboard went quiet.